A senior developer who reviews most of his team's changes is wary of machine-written fixes. He does not want to open a proposed change only to find that it fails the tests.

Chunk, CircleCI's agent built with Claude, checks its work before he would see it. It operates as a closed loop: a natural language task goes in, and a validated pull request (PR) comes out. Claude generates a fix, and CircleCI pipelines validate it. If the pipeline fails, Claude reattempts. The customer receives a PR that is already "green," meaning it has passed the pipeline. The CI pipeline serves as attestation that the change meets testing, linting and static analysis standards, so the reviewer starts from a change that has already cleared those checks.